**Granting a Managed Agents agent `tickets:read`**

An agent in Claude Managed Agents asks for the `tickets:read` scope on your MCP server. Anthropic presents a workload authorization grant on its behalf, meaning a signed JWT that names the agent and its organization, and your authorization server finds nothing wrong with it. You answer with a bearer token, state its lifetime and omit any refresh token:

```json
{"access_token": "eyJ...", "token_type": "Bearer", "expires_in": 300, "scope": "tickets:read"}
```

That JSON is the successful token response for this beta feature, which requires requesting access.